Tooling, in the cost buildup of the `quote-build` skill in Anthropic's Claude for Manufacturing plugin, means fixtures or dies. It is often charged separately as NRE, non-recurring engineering, rather than amortized. Whether tooling is amortized or charged separately changes the comparison entirely, so the quote states which treatment applies and also states who owns the tooling at the end.